**Forum answer: "Which `ToolUnionParam` field turns on the PowerPoint skill in Go?"**

*Question.* I use the Anthropic Go SDK and want Claude to build presentations with Agent Skills. I looked for a skill option in `Tools`, then wondered whether I must switch to `client.Beta.Messages.New`. Where does it go?

*Answer.* Skills are attached to the request's `Container` field, through its `OfContainers` variant. `Tools` has a different duty here: it must contain a code execution tool, because skills need one. You can stay on `client.Messages.New`, since `OfContainers` and the other variant, `OfString`, are both non-beta and are set on `anthropic.MessageNewParams`.

Anthropic's presentation skill is identified by type `anthropic.SkillParamsTypeAnthropic`, id `"pptx"` and version `"latest"`:

```go
skills := []anthropic.SkillParams{
    {Type: anthropic.SkillParamsTypeAnthropic, SkillID: "pptx", Version: anthropic.String("latest")},
}

response, err := client.Messages.New(ctx, anthropic.MessageNewParams{
    Model:     "claude-opus-5-6",
    MaxTokens: 16000,
    Container: anthropic.MessageCreateParamsContainerUnion{
        OfContainers: &anthropic.ContainerParams{Skills: skills},
    },
    Tools: []anthropic.ToolUnionParam{
        {OfCodeExecutionTool20260521: &anthropic.CodeExecutionTool20260521Param{}},
    },
    Messages: []anthropic.MessageParam{
        anthropic.NewUserMessage(anthropic.NewTextBlock("Create a 3-slide presentation on tide pools")),
    },
})
if err != nil {
    log.Fatal(err)
}
```

Notice that `ContainerParams` has no `ID` in this first call. When you send a follow-up such as "Add a fourth slide", pass the same `skills` slice and the same `CodeExecutionTool20260521Param` tool, set the container `ID` next to `Skills`, and grow `Messages` by two entries: `response.ToParam()`, which turns the reply into history, and the new user message.